The `cancel` method on `client.messages.batches` cancels a Message Batch in the Claude API Ruby SDK. Give it the ID of the batch, which is the `id` on the object returned by `client.messages.batches.create`. `:canceled` is among the result types that `results_streaming` can report for a request, alongside `:succeeded`, `:errored` and `:expired`.

```ruby
client.messages.batches.cancel(batch.id)
```